When a Claude conversation hits the preserved-thinking 400 on turn after turn, look at how the error is handled. A harness that removes thinking blocks for one retry, with no record of having done so, puts the same refused blocks back into the following request. Nothing ends the cycle before the conversation itself ends. This failure mode is an unrecorded strip, and the fix is to make the removal deterministic and record it so that later turns omit those blocks.